**Append-only habit one: return assistant turns untouched**

An append-only integration keeps thinking valid on Claude models with preserved thinking, and its first habit concerns assistant turns. Each one goes back to the Claude API exactly as the API returned it. Thinking blocks whose text is empty are included in that rule. Skipping them is one cause of failing the prefix check, the test that requests carrying thinking blocks receive on these models.